**Finding labels, scores and coordinates after label transfer**

After scANVI label transfer, each query cell's label is in `obs["predicted_cell_type"]`, taken from `scanvi_query.predict()`. Its confidence is in `obs["prediction_score"]`, the per-cell maximum of the probabilities returned by `predict(soft=True)`. The column `obs["confident_prediction"]` records whether the score reaches the threshold, which defaults to 0.5, and `obsm["X_scANVI"]` holds the latent representation.

```python
soft = scanvi_query.predict(soft=True)
adata_query.obs["prediction_score"] = soft.max(axis=1)
adata_query.obs["confident_prediction"] = adata_query.obs["prediction_score"] >= confidence_threshold
```

All four fields are written by `transfer_labels`, the pipeline function in the scvi-tools label transfer reference of Anthropic's bio-research plugin.